# Questions and answers: how IDC's product and marketing teams use Claude

**Where do these details come from?**
They come from Anthropic's article dated October 28, 2026. It announced that IDC Research (IDC), described as a global leader in technology intelligence for more than 60 years, had rolled Claude out across its own company. The same article announced that IDC had worked with Anthropic to bring its IDC Quanta platform into Claude, available to IDC customers that day.

**What did product managers do with Claude Code?**
They built working prototypes before engineering started. The article said this cut the time a feature takes to reach engineering from months to weeks.

**Did engineers see a comparable change?**
IDC's engineers used Claude Code to run tests in parallel. A code review that once filled five days was done in about 30 minutes, according to the article. It also reported that writing a new test to check that code works took about 20 minutes, where it had taken days.

**How was Cowork used?**
Product teams gave Cowork their research and internal files, and it wrote the first draft of a plan. Planning sprints shrank from three weeks to three days.

**What did the content marketing team build?**
It built an assistant in Claude that drafts much of IDC's marketing content. The assistant optimizes that content for search and AI answer engines, abbreviated SEO/AEO, and checks it against buyer personas and IDC's own research.

**Who publishes the marketing content?**
The team does. After the assistant's work, IDC's content marketers edit, proof and publish it.